Mei has just joined a team that maintains a recipe-sharing web app. She has cloned the repository, and she wants to talk through the code with Claude from her terminal, asking follow-up questions as she goes.

Claude Code's command-line interface fits this, because it offers an interactive session. Running the command with no arguments starts one:

```bash
claude
```

Since Mei already knows her first question, she can skip a step and put it in quotes after the command:

```bash
claude "explain this project"
```

This second form also starts an interactive session, but it uses the quoted text as the initial prompt. Both forms give her an interactive Claude Code session, and they differ only in whether the first prompt is supplied on the command line.